**Query fails when comparing two columns of different types. What fix does Claude's SQL skill use?**

An explicit cast. A cast converts a value to a stated data type. The `sql-queries` skill, part of the Data Analyst plugin in Anthropic's knowledge-work-plugins repository, lists type mismatches among the reasons a query fails, and it directs Claude to cast explicitly when comparing different types. It shows two forms, both of which convert a column named `col` to a date:

```sql
CAST(col AS DATE)
col::DATE
```

With either form, the query states which type the comparison should use. If `col` is being compared with a date, casting it to `DATE` puts both sides in the same type.